`aws_profile` sits third in the order that the beta Claude Platform on AWS client (`AnthropicAWS` in Python) follows to choose credentials. It names an AWS profile. Two other creation arguments rank above it: `api_key` comes first, and the pair `aws_access_key` plus `aws_secret_key` comes second. Below it are the sources that come from outside the constructor call: the `ANTHROPIC_AWS_API_KEY` environment variable is fourth, and the default AWS credential provider chain is fifth and last.